**`mcp-name:` for PyPI packages**

`mcp-name: $SERVER_NAME` is the string that the MCP Registry (in preview) searches for to verify ownership of a PyPI package. It looks in the package README, which becomes the package description on PyPI. The `$SERVER_NAME` part MUST match the Model Context Protocol (MCP) server name in `server.json`. The string may be hidden in a comment. It needs a boundary after it, such as `-->` or a newline, since a directly attached period prevents the match.

```markdown
# Database Query MCP Server

This MCP server executes SQL queries and manages database connections.

<!-- mcp-name: io.github.username/database-query-mcp -->
```